A junior developer at a web agency, Temitope Mwangi, has been asked to add an automated security check and is unsure where the file goes or what access it needs. The Quick Start for Anthropic's claude-code-security-review GitHub Action puts the workflow in `.github/workflows/security.yml`. It fires whenever a pull request event occurs, runs on the `ubuntu-latest` runner, and asks for two permissions:

```yaml
name: Security Review

permissions:
  pull-requests: write  # Needed for leaving PR comments
  contents: read

on:
  pull_request:

jobs:
  security:
    runs-on: ubuntu-latest
```

Write access to pull requests is there so that the action can leave its findings as comments. Repository contents are granted read access only. The checkout step and the review step itself follow under `steps:` inside the `security` job.